Calling the Zoom REST API with a Server-to-Server OAuth token means appending the endpoint to the v2 base URL, sending the token as a bearer credential, and declaring JSON content:

```javascript
const config = {
  method,
  url: `https://api.zoom.us/v2${endpoint}`,
  headers: {
    'Authorization': `Bearer ${token}`,
    'Content-Type': 'application/json'
  }
};
```

In the Authentication Guide of the Zoom plugin for Claude, the credentials behind that token come from the environment variables `ZOOM_ACCOUNT_ID`, `ZOOM_CLIENT_ID` and `ZOOM_CLIENT_SECRET`. A call such as `zoom.apiRequest('GET', '/users')` runs this code, which belongs to the example class `ZoomAuth`.